**Q: I keep hearing that Smartsheet "went all in" on Claude. What did the company actually deploy, and for whom?**

Smartsheet deployed Claude in three places in early 2026, according to Anthropic's case study on the company. Customers got a conversational AI layer, the engineering team got Claude Code, and every employee got Claude Enterprise. The rollout therefore covered the product, the codebase and the wider company.

For scale, Smartsheet is a work management platform used by more than 120,000 organizations, including over 85% of the Fortune 500. Those customers run business critical projects on it and need insights from their data while its governance, auditability and security persist.